To see which MCP handshake step failed for a stored OAuth credential in Claude Managed Agents vaults (beta), read `mcp_probe` in the `mcp_oauth_validate` response. How the refresh attempt ended is under `refresh`. This excerpt shows a 401 at `initialize` and no refresh token:

```json
{
  "mcp_probe": {
    "method": "initialize",
    "http_response": {
      "status_code": 401,
      "content_type": "application/json",
      "body": "{\"error\":\"invalid_token\"}",
      "body_truncated": false
    }
  },
  "refresh": {
    "status": "no_refresh_token",
    "http_response": null
  }
}
```

Alongside them sit `status`, `has_refresh_token`, `validated_at`, `vault_id` and `credential_id`. The whole object has the type `vault_credential_validation`.